**Q: I was browsing Anthropic's claude-for-legal repo on GitHub and found a file about dashboards. What is it for, and what's the thinking behind it?**

That file is `references/dashboard-template.md`, the dashboard template for Claude for Legal, Anthropic's set of reference agents, skills and data connectors for legal workflows. It is referenced by the "Dashboard offer" guardrail. Its opening instruction sets the priority for everything else in it: "Keep dashboards simple and consistent — the value is speed of comprehension, not visual polish." The rest of the file applies that idea with a fixed top-to-bottom structure, rendering rules for Cowork, Claude Desktop, Claude Code and Excel, rules for escaping untrusted input, and a short list of design limits headed "Keep it boring."